Keyword matching isn't enough for a recruiter's inbox tool: "Can we talk Thursday?" is an interview request, but no rule catches it. The developer who maintains the tool wants a rule to ask Claude about a message.

The email-agent demo in Anthropic's claude-agent-sdk-demos repository gives each listener, a TypeScript script that reacts to email events, the method `context.callAgent(options)`. It creates a client from `@anthropic-ai/sdk` and sends `options.prompt` as a single user message:

```typescript
const anthropic = new Anthropic({
  apiKey: process.env.ANTHROPIC_API_KEY
});

const response = await anthropic.messages.create({
  model,
  max_tokens: 4096,
  messages: [{ role: "user", content: options.prompt }],
  // plus a forced "respond" tool for structured output
});
```

The developer sets `ANTHROPIC_API_KEY` in the environment of the process. Because the request holds only one message, the prompt must include the email text to be judged, such as `email.subject` and `email.body`. The `max_tokens` value is fixed at 4096.